**Q: Auto mode in Claude Code runs permission checks throughout a session. Has anything been done about their cost, and can I see cache usage somewhere?**

Claude Code 2.1.221 addressed both points. It reduced prompt-cache costs for auto-mode permission checks by reusing the cached conversation prefix across decisions. For visibility, the same release improved the Stats panel, which now counts cache tokens in its token totals. The panel breaks the tokens down into four categories: input, output, cache read and cache write.